A freelance marketer asked for prospects to be added to one of her Apollo.io campaigns and got a preview sized for ten people. She never mentioned a number, and she also wonders how her campaign's name was picked out of the sentence.

Both results come from the parsing rules of `sequence-load`, a skill in the Apollo plugin for Claude Code and Cowork. The skill takes the sequence name from the text after "to", "into" or "→". The volume, meaning how many contacts to add, defaults to 10 when none is specified. This sample command names Cold Outreach v2 after the arrow and gives no number, so the default applies:

```
/apollo:sequence-load SDR managers at fintech startups → Cold Outreach v2
```

To get a different volume, she states it, as this sample does with 15:

```
/apollo:sequence-load reload 15 more leads into "Enterprise Pipeline"
```